An engineering lead covering for a product manager on leave has to produce a spec about saved views. She typed "write a spec" into Claude Cowork and then stopped, unsure what else a good request should contain.

A complete prompt for a PRD (product requirements document) asks for an interview, names the template and a model document, and requests scope and open questions. With Cowork pointed at a folder holding `prd-template.docx` and `PRD-bulk-export.docx`, she can use:

```
Write a PRD for the saved-views problem. Interview me first about the problem, who hits it, the constraints, and how we'd measure success. Then draft it in prd-template.docx, call out the goals and non-goals, match the depth of PRD-bulk-export.docx, and flag every open question for design review.
```

For another project she swaps in her own problem and file names. The prompt needs no plugin.